**Finance asked me to forecast spend after we swap Claude Haiku 4.5 for Claude Haiku 5.5. What do I need to remeasure?**

Three things shift in Messages API traffic. First, Claude Haiku 5.5 uses a different tokenizer, and identical input text yields approximately 30 percent more tokens than on Claude Haiku 4.5; the exact increase depends on the content. Second, a request that leaves out the `thinking` parameter runs with adaptive thinking on Claude Haiku 5.5. Third, large images count as more visual tokens, which raises cost: a 2,000 by 1,500 pixel image costs about 2.5 times as many.

Count your prompts again with `model` set to `claude-haiku-5-5`, and apply Claude Haiku 5.5's prices, including its higher prices for long prompts. Review `max_tokens` as well, since a limit tuned for Claude Haiku 4.5 might cut off equivalent output.